A setup script in an Anthropic-hosted Claude Code cloud environment is not rerun when a session's VM is restored after sitting idle. An edit to the script therefore reaches an existing hosted session only if its VM was reclaimed and gets rebuilt. For an immediate effect, either run the new commands inside the session or start a new session.